Reading an agent definition in Claude Managed Agents (beta) tells you which MCP (Model Context Protocol) servers it uses, but it shows no credentials for them. The agent carries only an auth-free `mcp_servers` entry, such as `{ type: "url", name: "my-tools", url: "https://my-mcp-server.example.com/sse" }`. The credentials for that URL go in a vault, which is attached when a session is created, through the TypeScript SDK parameter `vault_ids`:

```typescript
const session = await client.beta.sessions.create({
  agent: agent.id,
  environment_id: environment.id,
  async_tools: { type: "enabled" },
  vault_ids: [vault.id],
});
```